Registering a CA certificate, or opening the session in the workspace the tunnel was created in, is the fix when you can't select your Claude Platform MCP tunnel (research preview) for an agent. Which action helps depends on what is missing. Only tunnels that belong to the session's workspace and hold one or more active certificates are offered, a filter applied by the agent MCP server picker.